**Q: Signing a user out versus removing them: same call in the Rust SDK, or two?**

Two separate methods, both on the beta resource `client.beta().organization().users()` in the Anthropic Rust SDK. `sign_out(UserSignOutParams)` sends `POST /v1/organizations/users/{user_id}/sign_out` and returns a `BetaOrganizationUser`. `remove(UserRemoveParams)` sends `DELETE /v1/organizations/users/{user_id}` and returns `UserRemoveResponse`. Note the name of the second method: although it issues an HTTP DELETE, it is called `remove`, and this resource has no method named `delete`.

```rust
// sign_out_params: UserSignOutParams -> BetaOrganizationUser
client.beta().organization().users().sign_out(sign_out_params).await

// remove_params: UserRemoveParams -> UserRemoveResponse
client.beta().organization().users().remove(remove_params).await
```